**We run Kubernetes, but not on Google. Are the install steps for self-hosted Claude Managed Agents useless to us, and what would end up on the cluster anyway?**

They still apply. The steps are written for Google Kubernetes Engine (GKE), and another kind of cluster follows the same sequence. What changes is the set of cluster prerequisites and a few chart values.

Two Helm charts from the release archive make up the deployment: `cma-server` for the server side and `cma-sandboxes` for the pods where agents run their tools. Together they put the whole stack on your cluster. The one piece that neither chart includes is the PostgreSQL database, which you provide separately at an address the cluster can reach.